**Did something change about how Claude stores what it remembers about me?**

Yes. Anthropic changed the format of Claude's memory, the feature that lets Claude keep information from your conversations for later ones. Memory used to take the form of one summary, written once a day. It now consists of separate entries, and each entry is filed under a category. A screenshot in Anthropic's changelog post, titled "Claude's memory is now a set of entries, not a daily summary," shows the Memory page of Claude's Settings dialog with entries sorted under two categories, Habits and People.